**A batch client that presents an API key**

Submitting message batches to Claude Platform on AWS with an API key involves two separate questions in IAM. One is whether the principal may call `POST /v1/messages/batches`, which `CreateBatchInference` answers. The other is whether it may authenticate with a bearer token instead of AWS SigV4. That second permission is `aws-external-anthropic:CallWithBearerToken`. Since it is tied to no route, holding it alone does not let the client create a batch or reach any other endpoint.